# Troubleshooting: MCP Progress Updates Are Missing or Incomplete

These entries cover clients and servers on the Model Context Protocol (MCP), specification version 2026-07-28. A progress token is the identifier a client attaches to a request when it wants status updates.

**The client sent a token and received no updates.** This is permitted behavior. Progress tracking for long-running operations is optional in MCP: the server MAY send notifications about requests the client issued, and it MAY equally choose to send none. Still, confirm that the request placed `progressToken` inside `params._meta` and that the token is a string or an integer, since it MUST be one of those two types.

**Updates arrive at uneven or sparse intervals.** The server sets the pace. It MAY send notifications at whatever frequency it deems appropriate.

**There is no `total` to calculate a percentage from.** A server MAY omit `total` when it is unknown. The `progress` number MUST keep rising regardless, so the client can still show forward movement.

**The client cannot find the token in the notification.** It may be looking in `_meta`. In a notification the token sits directly in `params`:

```json
{
  "jsonrpc": "2.0",
  "method": "notifications/progress",
  "params": {
    "progressToken": "abc123",
    "progress": 50,
    "total": 100,
    "message": "Reticulating splines..."
  }
}
```

**Updates for two requests are mixed together.** Check for a reused token. The client may choose tokens by any means, but each one MUST be unique across all active requests.